**claude-opus-4-1-20250805, Claude Sonnet 4.5 and Claude Opus 4.5 in the Python SDK**

The model ID `claude-opus-4-1-20250805` was added to the Anthropic Python SDK in version 0.61.0 on 2025-08-05. Support for Claude Sonnet 4.5 followed in version 0.69.0 on 2025-09-29, and support for Claude Opus 4.5 arrived in version 0.75.0 on 2025-11-24. Claude Opus 4.1 was later marked as deprecated in the SDK, in version 0.106.0 on 2026-06-05.